Snowflake's security perimeter is where Claude runs in the Snowflake integration described in Anthropic's customer case study. Because of this placement, Snowflake customers can build and deploy AI applications while keeping their data governed. The case study says security played a crucial role in Snowflake's decision to choose Claude, and it points to alignment between Snowflake's priority on security and privacy and Anthropic's dedication to building secure and reliable AI.